Knowing the string that names a Claude model, such as `claude-sonnet-5` for Claude Sonnet 5 on the Claude API, is separate from understanding how such names behave. A developer who wonders how model IDs function, what an alias does, or how a pinned snapshot works can find all three topics explained in one place. Claude Platform covers them at https://platform.claude.com/docs/en/about-claude/models/model-ids-and-versions, on the page titled "Model IDs and versioning".